**Q: If the connection dies just after Claude writes the last word of its answer, do I lose the answer in Claude Code?**

No, you keep it. When a server error, a dropped connection, or a stalled stream arrives after Claude has finished the response, Claude Code keeps the complete response and ends the turn normally. It doesn't retry the request, so the finished answer isn't replaced by a newly generated one.

Timing is what matters here. This handling applies only once the response is finished. Failures that arrive earlier follow other rules: for example, a connection that drops before Claude has completed any part of its response is retried with exponential backoff.